**I assumed the only way to test a domain-registration agent on Porkbun end to end was to pay for a cheap throwaway domain. Is that so?**

No purchase is needed. Users of the Porkbun MCP server can mint a sandbox key, which the plugin's Claude marketplace listing describes as free and isolated. The key exists to rehearse the full domain lifecycle "without spending money or touching a real registry." An agent working under a sandbox key can therefore practise the whole flow with no charge and with no effect on a real registry. The sandbox key is distinct from the server's documentation-search and mock tools, which need no credentials at all. The server itself is the official Porkbun one, built on the Porkbun v3 API.